An administrator of a third-party (3P) Claude Desktop deployment can learn when a managed-configuration setting will stop being accepted, and what replaces it, by looking directly beneath that setting in the Setup window. The date and the alternative are shown there in a deprecation notice, which first shipped with Claude Desktop v1.52386.0 on 2026-09-10.